**Q: I heard Claude Code artifacts are only for Team and Enterprise customers. I'm on Pro, so am I out of luck?**

No, Pro is included. Artifacts, the live interactive pages that Claude Code publishes from a session to a private URL on claude.ai, are available on five plans: Pro, Max, Ultra, Team, and Enterprise. Being on one of those plans isn't the whole story, though, because further availability requirements also apply. If Claude tells you it can't publish, or it writes a local HTML file and gives you no link, artifacts aren't enabled for that session, and you should check the availability requirements.